To make the math behind a reorder visible, each line can be laid out as a block of labeled rows. A heading gives the item and its SKU. Below it come the 28-day and 7-day sales rates, units on hand and inbound, days of cover, lead time plus buffer, and a status such as ORDER NOW. The last rows name the rate used for sizing, the target, the order quantity with its pack rounding, and the cost. This layout is the example template of the inventory-planner skill in Anthropic's small-business plugin, which asks that every line show its work.